**`compact_20260112` trigger minimum and other options**

The `compact_20260112` edit enables server-side compaction in the Claude API (beta `compact-2026-01-12`), which summarizes a conversation inside the API. Its `trigger` threshold has a floor: it must be at least 50,000 tokens. Besides the trigger, the edit's options include `pause_after_compaction` and custom `instructions`. The TypeScript example below uses a valid value of 100,000.

```typescript
context_management: {
  edits: [{ type: "compact_20260112", trigger: { type: "input_tokens", value: 100_000 } }]
}
```